A market analyst, Ravi, has an agent that drafts weekly reports. Partway through, it must dig through background material on one competitor, and Ravi would prefer that digging to happen separately from the conversation in which the report is being written. His workaround is to launch a second script by hand and paste in its findings.

The Claude Agent SDK covers this with subagents, which take on an isolated subtask, such as research or review, in a fresh context. Two settings are involved: the `agents` parameter, where Ravi defines his research subagent, and `allowedTools: ["Agent"]` (the TypeScript spelling of the option). Subagents differ from agent teams, which coordinate several Claude Code instances and are not directly configured through SDK options. Any hooks that Ravi has set up, whether filesystem or programmatic, also fire inside the subagent.